**Briefing for security leads: planning model-assisted vulnerability work**

*Anthropic's position.* In its guide "Using LLMs to secure source code," dated May 27, 2026, Anthropic said it believes that finding and exploiting vulnerabilities in code is getting easier for models. It concluded that defenders have to find and fix flaws in their own code before adversaries exploit them. Anthropic described the work as "critical and high stakes" and added that, done right, it begins a larger, more hopeful shift in which vulnerabilities are found and fixed before attackers exploit them.

*What a first engagement involves.* The guide, which covers working with Claude Opus, recommends choosing one service or package. The team bootstraps a threat model (a decision about what counts as a vulnerability) from the code and docs and goes through the interview. It invests in a sandbox of its environment, then scans. An independent agent verifies the findings. The team triages by its own criteria, reviews everything rated high and above, patches, and re-scans periodically.

*Where the money goes.* Expect the first scan to surface more findings than anticipated, most of which will need verification and triage. The guide's instruction is direct: "Budget for the pipeline after the scan before you budget for more scanning."

*How far some teams had gone.* At the time of the guide, some teams had connected their harnesses to events:

- A bug bounty report triggers an automated variant analysis.
- A security review triggers scanning and has candidate findings attached.
- A verified vulnerability updates the static analysis tooling to prevent it in the future.